**Our family law students need to ask about safety and any orders already in place. I assume `family.md` in the Claude for Law School Clinics plugin includes both?**

It does. Safety and existing orders are both among the topics in `family.md`, the family practice-area intake template for the plugin's `/client-intake` skill. In full, the template covers relationship, children, safety, existing orders and timeline. An intake template in this plugin is a file containing the questions to ask a client, in the order to ask them, along with notes on sensitive handling. The plugin is the legal-clinic plugin in Anthropic's claude-for-legal GitHub repository.